A weekly or monthly report of Claude API usage calls for `1d` buckets, a study of daily patterns calls for `1h`, and minute-level analysis calls for `1m`. The legacy Usage and Cost API adds up a Claude Console organization's usage in these fixed intervals. The choice goes into the `bucket_width` query parameter of `/v1/organizations/usage_report/messages`, for example `bucket_width=1h`.